Sora 2 Image-to-Video in QuickDesign accepts a single `--image` and has no reference grammar, so labels such as `@Image1` or `@Image2` cannot be used in its prompts. As a result, the reference image acts as a hint and not as an anchor, and small details like shirt color or room props are sometimes reinterpreted. The QuickDesign skill in anthropics/claude-plugins-community judges `sora2-i2v` less reliable for product-fidelity work and recommends Seedance R2V (reference-to-video) for products.